A single trailing slash matters when a Zoom app sends its `redirect_uri`, because the value has to be an exact match for what the app configuration holds. Making the two identical is the remedy for what the Zoom plugin's zoom-oauth skill (anthropics/knowledge-work-plugins) names as the most common OAuth error in Zoom integrations. That error is the redirect URI mismatch, and its code is 4709.